**My Claude Managed Agents lead spawns three reviewers, which is fine for small diffs. How do I make it scale up when a change touches lots of files?**

Write the switching point into the coordinator's `system` prompt. A coordinator in a multiagent session (beta) can spawn subagents or start a workflow run, which handles work with many pieces better than a roster of subagents does. An engineering lead's prompt can include this line:

```text
When the change touches more files than three reviewers can cover, start a workflow run that gives each file to a Concurrency reviewer instead.
```

Pair it with the reviewer's ID in the `workflows` block of the `multiagent_20261001` config. In the Python SDK, where `reviewer` is the agent created earlier:

```python
"workflows": {"type": "enabled", "predefined_agents": [reviewer.id],
              "inline_agents": {"type": "disabled"}}
```